"As-is" is the basis on which Anthropic provides MCP tunnels on Claude Platform, a research preview on the Claude API for calling private Model Context Protocol (MCP) servers. Anthropic makes no commitment on uptime, support, or continuity, and it may modify or discontinue the feature at any time. Cloudflare, the third-party network provider the tunnels depend on, makes no availability commitment for the underlying transport. Access can be requested at https://claude.com/form/mcp-tunnels.